Imagine a team changes its name and the matching Claude Enterprise group needs to follow. An automation first reads the existing groups and their members, then renames the group and adds two new people. On an Enterprise Admin API key, the first step is permitted by `read:rbac_groups`. The rename and the additions are permitted by `write:rbac_groups`, the Admin API user management scope that also creates groups, deletes them, and removes group members.